**Q: Could you show concretely what goes over the wire if my agent wants to hear about new pull requests through MCP webhooks?**

SEP-3415 (MCP Events extension, created 2026-10-05) has an end-to-end example with a GitHub MCP server. The client SDK calls `events/subscribe` with this shape, where `url` points at a forward proxy:

```
{name: "pull_request.opened",
 arguments: {repo: "acme/webapp"},
 delivery: {mode: "webhook", url: "https://proxy/.../hooks", secret: "whsec_..."}}
```

The server answers with `{id, refreshBefore, cursor, truncated}`. When a pull request is opened, the server POSTs `{eventId, name, timestamp, data, cursor}` to the proxy, along with a Standard Webhooks signature. In the example, `data` holds the pull request's number, title, author and URL. The proxy buffers events and serves them to the client over poll or push, and the SDK then wakes the agent with the payload.